After Kofi moved his project to Microsoft Foundry, Claude began getting refused on command after command during a long unattended migration of test files. His settings still name the reviewing model he chose under his previous setup.

Kofi is using Claude Code's auto mode, in which a classifier model reviews actions, and he picked that model with `CLAUDE_CODE_AUTO_MODE_MODEL` (v2.1.302 or later). If the provider can't serve the model in that variable, nothing checks the actions. The checks fail, so Claude Code denies each action it checks. This differs from a model policy exclusion, where the default classifier model takes over.

He has two fixes. He can set the variable to a model that his provider serves, and the provider's own full model IDs work. He can also remove the variable.